A Claude Code plugin can't be switched off from the shell while something still requires it. If the requirement comes from another enabled plugin that depends on it, the failure from `claude plugin disable` lists those dependents, and disabling them first is the next step. If the requirement comes from your organization, which mandates it as a synced plugin, `claude plugin disable` fails without saving any change.